Reproducing a bug reported against one particular revision calls for starting the agent at that exact commit, not at the repo's default branch, which is what a Claude Managed Agents (beta) session gets when nothing else is specified. The optional `checkout` field on the `github_repository` resource handles this with a commit SHA, and it also accepts `{type: "branch", name: "..."}` for a named branch. In TypeScript, with `commitSha` holding the SHA:

```ts
{
  type: 'github_repository',
  url: 'https://github.com/owner/repo',
  authorization_token: process.env.GITHUB_TOKEN,
  checkout: { type: 'commit', sha: commitSha },
}
```